**TypeScript here. What becomes of `createSdkMcpServer` when my own tool moves to Claude Managed Agents?**

It goes away. The Claude Agent SDK exposes a custom tool by wrapping it in an SDK MCP server, which in TypeScript is registered under `mcpServers`:

```typescript
mcpServers: {
  weather: createSdkMcpServer({ name: "weather", version: "1.0", tools: [getWeather] })
}
```

Python code does the same with `create_sdk_mcp_server("weather", "1.0", tools=[get_weather])` under `mcp_servers`.

Claude Managed Agents (beta) needs no such wrapper for a custom tool. You list the tool directly in the agent's `tools` as `{"type": "custom", ...}`, giving it a `name`, a `description` and a JSON Schema `input_schema`. With the SDK no longer dispatching the function, your client watches for `agent.custom_tool_use` events, runs the function and answers with `user.custom_tool_result`.